**`otelHeadersHelper` and the endpoint origin check for direct export**

`otelHeadersHelper`, if set in any Claude Code settings source by an administrator or a developer, keeps telemetry on the Claude apps gateway relay instead of going directly to a collector. A related check concerns where the endpoint comes from: it must be delivered by the gateway itself. The same `OTEL_EXPORTER_OTLP_ENDPOINT` variable placed in an MDM profile or a local `managed-settings.json` leaves exports on the relay. Claude Code (v2.1.265 or later for direct export) runs these checks before exporting a signal, and a signal whose check fails stays relayed.